The knockout table in the ip-legal `/clearance` skill (Anthropic's claude-for-legal repository) lists intrinsic bars to a trademark, two of which concern misrepresentation and place names. By its account, a mark is deceptive or deceptively misdescriptive when it misrepresents a material feature: it suggests a quality the goods don't have, and that quality would matter. The geographic bar, primarily geographically descriptive or deceptive, is flagged when the mark is a place name plus a generic term, or a place name on goods where customers would assume that origin.